While an agent reconciles warehouse stock counts, it sends staff notes on how the work is going. The developer charts token use in two colors, reasoning and final report, and had assumed those notes belonged under reasoning. The final-report bar kept looking too tall.

Those notes are progress updates, and the Claude API counts them differently. They add to `output_tokens` at their full length, and they aren't included in `thinking_tokens`, the field under `usage.output_tokens_details` that reports how much of the output went to thinking.

```json
{
  "usage": {
    "input_tokens": 64,
    "output_tokens": 505,
    "output_tokens_details": {
      "thinking_tokens": 163
    }
  }
}
```

In a response like this, the 342 tokens outside thinking would contain any progress updates along with the answer. The second color is better labeled "non-thinking output."